**What does the Claude API actually do with `allowed_callers`? Is it an access control list or just a hint?**

It has two effects, and neither is access control. First, the field on a tool definition determines how the tool is presented to Claude: as something to call directly (`"direct"`), from code in a code execution container (`"code_execution_20260120"`), or both. Second, it is validated against the request's `tool_choice`, so the two settings aren't independent.

Models that support programmatic tool calling, for example `claude-opus-5-6`, are strongly guided to respect the field. The API, however, does not use it to block direct calls. Keep your client able to process a direct `tool_use` block for every tool you define, and don't treat the field as a security boundary.